When a Claude-generated file was created, what MIME type it has and how many bytes it occupies are details the Claude Compliance API reports only when they are available, so any of them can be null. They come with the metadata for a file the assistant produced through tool use. In `GeneratedFileRetrieveResponse`, the date-time creation timestamp is `created_at`, the stored file's MIME type is `mime_type`, and its numeric size in bytes is `size_bytes`.